**Can my error handler tell a mistyped URL from a missing credential in the Compliance API?**

*I'd like to log them as separate failure categories.*

The response alone won't separate them on most endpoints. A request without an accepted credential gets the same answer as a request for a path that does not exist: status 404, type `not_found_error`, message `Not found`.

```json
{
  "error": {
    "type": "not_found_error",
    "message": "Not found"
  }
}
```

No resource ID influences this body, so it tells you nothing about whether a chat or file exists. List endpoints, such as `GET /v1/compliance/activities`, return it as well. The organization `settings` and `security_posture` endpoints are exceptions and answer unauthenticated requests with 401 `authentication_error`. Elsewhere, compare calls: a failure on one path while others succeed points to the path.